Rafael's OAuth server kept rejecting Claude's token even though the signature keys and audience appeared correct. The cause was his JWT library, which refused a token type it hadn't been told to allow.

An authorization server connected through Claude Tag's federated agent access has to accept two values in the token's `typ` header: `oauth-wag+jwt` and `JWT`. Some libraries reject `oauth-wag+jwt` until they are configured to permit it, so Rafael enables both.

He also confirms the issuer and key settings, which match those for a gateway. The issuer is `https://identity.anthropic.com/agents`. The signing keys come from that issuer's discovery document, `https://identity.anthropic.com/agents/.well-known/openid-configuration`. The only algorithm to accept is ES256.